Some speed changes to a Claude API workload produce numbers too close to call when measured alone against the current setup. The difference in seconds may be smaller than the noise, or quality may land so near the required bar that noise could put it on either side. A favorable point estimate keeps such a change as a candidate for the later combinations of changes. In a measured latency search, which weighs many changes on an eval, the status recorded for it is "can't tell", with a one-line reason.